`bedrock-mantle` endpoints (Claude in Amazon Bedrock) accept Claude beta names through the `anthropic-beta` header, the same way the Claude API does:

```
anthropic-beta: thinking-binding-controls-2026-08-01
```

The InvokeModel API on Amazon Bedrock works differently. It does not read betas from a header, so the names go in the request body's `anthropic_beta` array, each as a separate element. Code that calls Claude through both Bedrock interfaces therefore needs both forms. Not every platform accepts every beta.